**Can I delete a memory by its file path, like `/preferences/formatting.md`? That's how I created it.**

Creation goes by path, but deletion goes by ID. In a Claude Managed Agents memory store (a workspace-scoped collection of small text files that persists across sessions, in public beta), every memory has a `mem_...` ID. The host-side delete call takes that ID plus the store's ID. With the Python SDK:

```python
client.beta.memory_stores.memories.delete(mem.id, memory_store_id=store.id)
```

Here `mem` is the memory object returned by a call such as `memories.create` or `memories.retrieve`. To make the delete conditional on the memory's content hash, also pass `expected_content_sha256`. The SDK sets the `agent-memory-2026-07-22` beta header on this call automatically. Leave `managed-agents-2026-04-01` off, because sending both headers on a memory store request returns a 400.